Landing on the same line in an outside editor as the cursor occupied in the prompt became the behavior in Claude Code 2.1.286, provided the editor is one that accepts a line number. The feature that received this improvement in Anthropic's terminal coding tool is the external editor, which is reached with Ctrl+G.